**Test plan: a Python handler for Message Batch results**

The unit under test receives one `result` at a time from an ended batch of the Message Batches API, the asynchronous bulk interface for Claude API Messages requests.

```python
def classify(result):
    outcome = result.result
    if outcome.type == "errored":
        if outcome.error.error.type == "invalid_request_error":
            return "fix"
        return "retry"
    return outcome.type
```

**Fixtures.** Model them on the real results file, which is `.jsonl` with one valid JSON object for each request. A line has a `custom_id` and a `result`, as in `{"custom_id":"my-first-request","result":{"type":"succeeded","message":{...}}}`. Succeeded fixtures fill `message` with fields such as `id`, `role`, `model`, `content`, `stop_reason`, `stop_sequence`, and `usage` with its `input_tokens` and `output_tokens`.

**Case 1: failed request.** An `errored` fixture has no message, because the API creates none when a request fails. It has `result.error` in the standard error shape. Invalid requests and internal server errors are both possible causes, and these requests aren't billed.

**Case 2: validation error.** With the type `invalid_request_error`, expect `"fix"`. The request body must change before it is re-sent.

**Case 3: any other error type.** Expect `"retry"`. The handler treats it as a server error, which can be retried directly.

**Case 4: structured outputs.** `classify` returns `"succeeded"` for a successful request, but in rare cases the included message might not match the requested schema. Test that the caller checks the stop reason before using the result. On models later than Claude 5.5, a stop reason can reveal the mismatch.